**How to check a Plugin's content scan and reach after an upload**

These steps use the Plugins API, which serves Claude Enterprise organizations and is not available to Claude Platform (Claude Console) organizations or those with HIPAA readiness enabled.

1. Upload the files with an Admin API key that has the `write:plugins` scope.

```bash
curl https://api.anthropic.com/v1/organizations/plugins \
    -H 'Content-Type: multipart/form-data' \
    -H 'anthropic-version: 2026-10-21' \
    -H "Authorization: Bearer $ANTHROPIC_API_KEY" \
    -F 'files[]=@/path/to/file'
```

2. Find `content_scan` in the returned Plugin object. It covers the served version, the one claude.ai gives to members, and is null when that version has not been scanned.

3. Read `content_scan.status` before the verdict. A running scan shows `processing`, a scan that finished shows `completed`, and one that could not run shows `errored`. The `assessment` verdict is set only for `completed`.

4. Allow for repeat scans. After one scan of the version has completed, the field keeps describing the newest completed scan even while a later scan is under way. The exception is a period when the outcome cannot be read, during which `status` is `errored`.

5. Read `reach`, a separate classification of the served version as `remote`, `privileged` or `contained`, with `null` for unclassified. Do not treat `null` as `contained`. If a skill, command or other Markdown file that could change the value had frontmatter or text that was unreadable or past a size limit, the result is `null` or `privileged`, or `remote` when another declaration makes it so.

6. Take care when comparing with older versions, because `reach` normally reflects the rules in force when a version was stored. An older one can be `null`. It can be `contained` although the same files would now be `privileged`, `remote` or `null`, and it can be `privileged` although they would now be `contained` or `remote`.